**Getting a session summary that Claude Code will accept as your request**

To receive a summary, the request must count as your own input. Typing it in the terminal, the mobile app, the Desktop app, claude.ai/code, or through Remote Control qualifies. So do two programmatic routes: a prompt given to `claude -p`, and a message from your own Agent SDK application to a session it started. A prompt from a cloud scheduled task or some other program doesn't qualify, so delete the command from it. The command in all of these cases is `/recap`.